# Code review: summarizing `claude_artifact_exported` activities

This Python function summarizes artifact export records returned by the Claude Compliance API at `GET /v1/compliance/activities`.

```python
def summarize(a):
    via = "Claude" if a["acted_through"] else "page"
    dest = {"device": "device", "google_drive": "Drive",
            "notion": "Notion", "unspecified": "saved, unknown place"}
    return via, dest[a["export_destination"]], a["size_bytes"] / 1024
```

**Line 2.** Any non-null value is labeled as Claude, yet only `claude_tool` means that Claude made the export. The schema also lists `unspecified`, and more values may be added. The "page" label is too narrow as well, because null covers exports from an artifact's page or from its code. When the value is `claude_tool`, the `actor` field holds the person Claude acted for or the agent Claude acted as.

**The destination table.** "Saved" overstates what happened. An `export_destination` of `unspecified` marks a Claude Docs document that was served as a file or as Markdown to copy, and it may never have been saved. The direct lookup also raises an error on any destination added later. Both `acted_through` and `export_destination` are always present, so the risk lies in their values.

**The size.** `size_bytes` is the file size in bytes, or null when the size is not known. Dividing `None` fails.

Suggested revision:

```python
def summarize(a):
    through = a["acted_through"]
    if through == "claude_tool":
        via = "Claude"
    elif through is None:
        via = "page or code"
    else:
        via = through
    labels = {"device": "device", "google_drive": "Drive", "notion": "Notion",
              "unspecified": "served, possibly never saved"}
    dest = labels.get(a["export_destination"], a["export_destination"])
    size = a.get("size_bytes")
    return via, dest, None if size is None else size / 1024
```